Amara, who runs a cleaning service, asks for her numbers in chat and notices that some customers are late paying. She wants to know what to do next without facing a long menu.

On an interactive run like hers, the report-pack skill in Anthropic's Small Business plugin has Claude close with one line on what was delivered, then the single most relevant next step and at most two others. The skill maps three offers:

- A cash question raised by the pack: "cash forecast" runs `cash-flow-snapshot`.
- Overdue AR (accounts receivable) flagged by the business snapshot: "who owes me money" runs `invoice-chase`.
- Changing what the pack tracks: "build me a report" runs `report-builder`.

Three offers is the maximum, and one the owner declined that session is never repeated. Scheduled runs carry no such closing offers.